**Glob speed in Claude Code 2.1.336**

Glob, Claude Code's pattern-based file search, became faster in large repositories with version 2.1.336. The improvement applies to patterns that name a folder: such a pattern now searches only that folder. The example given in the Claude Code changelog names the `src` folder, so the search is confined to `src`:

```
src/**/*.ts
```